**`InviteDeleteResponse` (Anthropic beta organization API)**

`InviteDeleteResponse` is an object defined for the Invites endpoints of Anthropic's beta organization API, which manage invitations to join an organization. Its `type` field gives the deleted object type, and for Invites the value is always `"invite_deleted"`, which is also the default. Its `invite_id` field is a string that holds the ID of the Invite. The two fields have these shapes:

```
type: "invite_deleted"
invite_id: string
```